**When users must approve gateway settings in Claude Desktop on 3P**

Whether a user has to approve certain gateway settings in Claude Desktop on third-party (3P) depends on where the value came from. MDM profiles, the local configuration file and the Enterprise Admin Console apply values without approval. A bootstrap server's value waits for the user, except when machine-scoped device management supplied the server's address, and `trustBootstrapDelivery` can override that default. This behavior is labeled consent required, and it covers `inferenceGatewayBaseUrl` and the deprecated `inferenceGatewayOidc`.